In code review for a brewery inventory tool, a teammate questions one line. After stating the goal and the quality criteria for a reorder sheet, the code sends an extra chat message that reads "Please begin." The author added it for fear that the agent would otherwise sit idle.

The line can be deleted. In Claude Managed Agents (beta), the `user.define_outcome` event, which sets a session's target and its rubric of criteria, is itself the trigger. The agent gets to work as soon as it receives an event like this one:

```json
{
  "type": "user.define_outcome",
  "description": "Build a reorder sheet for hops and malt in .xlsx",
  "rubric": { "type": "file", "file_id": "file_01..." }
}
```

No additional user message event is required. A `user.message` remains available later for steering the work while it progresses.